`handle_item()`, spelled `handleItem()` or `HandleItem()` depending on the Anthropic SDK, processes exactly one work item for a Claude Managed Agents self-hosted environment. It is a method on `EnvironmentWorker`, the class that runs tools on your infrastructure. The item must already be claimed, because this method does no polling. If the work item is not a session item, the method ignores it and force-stops it on its own.